When the model name begins with "claude-3" and the goal is to let Claude request file edits through the Claude API, the Claude Academy course "Building with the Claude API" declares the built-in text editor tool under the name `str_replace_editor`, with version type `text_editor_20250124`. In Python, that schema stub looks like this:

```python
{"type": "text_editor_20250124", "name": "str_replace_editor"}
```

This pairing applies only to the "claude-3" prefix; the course gives every other model name a separate type and name.